When a Claude Managed Agents (beta) application passes a wrong `file_id` or points at an unreachable GitHub repository, it finds out before the run begins. Error handling for such mistakes belongs around the request that creates the session (`client.beta.sessions.create` in the TypeScript SDK). The timing follows from resource resolution, which takes place during session creation.